The Seer-to-PR workflow is Sentry's path from a detected issue to a pull request (PR). Seer, Sentry's AI debugging agent, first queries source code and telemetry, drawing on errors, logs, spans and metrics, to build a root cause analysis. It then hands the diagnosis to a Claude agent running on Claude Managed Agents. That agent plans a solution, implements the code change and creates the pull request. The developer's job shifts from writing the fix to reviewing it.